A hobbyist forum network sorts reported comments into categories, using roughly 100 million input and 10 million output tokens a month, and the developer needs to know which Claude model keeps the bill low. Base prices on Claude Platform are quoted per MTok, meaning per million tokens:

| Models | Input | Output | At this volume |
| --- | --- | --- | --- |
| Claude Sonnet 5.6, 5.5, 5 | $2 | $10 | $300 |
| Claude Sonnet 4.6, 4.5, 4 | $3 | $15 | $450 |
| Claude Haiku 4.5 | $1 | $5 | $150 |
| Claude Haiku 5.5 | From $0.10 | From $0.50 | From $15 |

Claude Sonnet 4.5 and Sonnet 4 are retired except on certain cloud platforms. Claude Haiku 5.5 (`claude-haiku-5-5`) is meant for high-volume, latency-sensitive work such as classification, which matches this task. Its prices are starting rates, so $15 is a floor and not a quote.